**Finding out who is on call in PagerDuty**

Answering "who is on call" through the PagerDuty API yields records that each carry `user`, `schedule`, `escalation_policy`, `escalation_level`, `start` and `end`. Code reading them should allow for a null `schedule`, since direct user targets may have none. The results narrow by user, escalation policy, schedule or time range through `user_ids[]`, `escalation_policy_ids[]`, `schedule_ids[]` and `since`/`until`. When only the next on-call per policy matters, `earliest` limits the output to that. The endpoint, listed in the pagerduty-api skill of Anthropic's claude-tag-plugins repository, is:

```
GET /oncalls
```